# Questions and Answers: Wrong Query Results and data-context-extractor

**What is the skill for?**
Data-context-extractor is a meta-skill in the Data Analyst plugin of Anthropic's `anthropics/knowledge-work-plugins` GitHub repository. It extracts "tribal knowledge", meaning company-specific data knowledge held by analysts, and turns it into a tailored data analysis skill, so that Claude understands the company's warehouse, terminology, metric definitions and common query patterns.

**How does it capture rows that should be excluded?**
While building a new skill, Claude is told to ask: "What should ALWAYS be filtered out of queries? (test data, fraud, internal users, etc.)" It listens for WHERE clauses that should always be included, for flag columns that mark exclusions, such as `is_test`, `is_internal` and `is_fraud`, and for specific values to drop, such as `status = 'deleted'`.

**How does it learn the local traps?**
A second question is "What mistakes do new analysts typically make with this data?" The skill names four things to listen for: historical vs current state tables, NULL handling quirks, timezone issues and confusing column names.

**What happens if an existing skill still falls short?**
Iteration Mode, the mode for improving an existing skill, handles that case. Claude loads the skill from an uploaded zip or folder, or finds it in the session, and reads its `SKILL.md` and reference files. It then asks which domain needs more context and which queries are failing or producing wrong results. Typical gaps are new terminology, undocumented table relationships, missing metric definitions, or a new domain such as finance, marketing or product.